When should a client stop reading a Claude Managed Agents (beta) event stream that carries workflow runs, the executions of programs an agent writes to run many agents? Termination ends the loop, as does an `end_turn` idle once every run has closed. A `requires_action` idle never does, nor does `end_turn` with a run outstanding. Your code must deal with anything else, including `refusal`, `budget_reached`, and `retries_exhausted`. In Python the value is at `event.stop_reason.type`.

```python
def should_stop(event, open_runs) -> bool:
    if event.type == "session.status_terminated":
        return True
    if event.type != "session.status_idle":
        return False
    reason = event.stop_reason.type
    if reason == "requires_action":
        return False
    if reason == "end_turn":
        return not open_runs
    print(reason)  # handle other stop reasons here
    return True
```